**I've got screen recordings of users testing our app and I'd love Claude to tell me what happens in them. How do people feed that in?**

Break each recording into frames. Claude Opus 4.5 and Claude Opus 4.6 can be used to analyze videos this way: you split the video into still images and give those frames to the model.

The approach suits these two models' strengths. Compared with previous Claude models, both perform better on image processing and data extraction, particularly with multiple images in context, and a set of frames is exactly that kind of input. Their vision improvements also extend to computer use, where they interpret screenshots and UI elements more reliably.